**Q: Why did the clinic memo tool ask me to write the rule statement myself instead of giving me one? I was hoping for a head start.**

Your clinic is probably on `guide`, the default value of the `pedagogy_posture` setting that a supervisor can put in a practice-area guide. In that posture, the `memo` skill in the legal-clinic plugin (Anthropic's anthropics/claude-for-legal repository) instructs Claude to produce the IRAC structure (Issue, Rule, Application, Conclusion) and the research-gap list, then ask you to draft each rule statement from your own research rather than hand you a framework. Claude is told to give feedback on what you wrote. It offers to fill in the framework rule for a section only after you have tried once.